**Keeping the stream open through a pause on a self-hosted server**

A session on a self-hosted Claude Managed Agents server can pause in the middle of a turn. For example, if no worker takes a `bash` call for about 3 minutes, the session waits until a worker returns the result, and the turn then resumes. Code that closes the event stream at every pause, as the hosted Session event stream guide's first example does, stops reading too early. With the Anthropic Python SDK, test the stop reason inside the loop over an open `stream`, and continue when a `session.status_idle` event reports `requires_action`:

```python
for event in stream:
    match event.type:
        case "session.status_idle":
            if event.stop_reason.type != "requires_action":
                break
```